A public library's reading-list assistant logs how many lookups remain outstanding after each reply. Its Python developer hunts for a status flag on each call and cannot find one.

The Claude API provides no such marker. In a response with `stop_reason: "tool_use"`, an unfinished server call is a `server_tool_use` block, a call to a tool that Anthropic runs, whose `id` has no matching result block in that response. An `mcp_tool_use` block from the MCP connector behaves the same way.

```python
answered = {getattr(b, "tool_use_id", None) for b in response.content}
pending = [
    b for b in response.content
    if b.type in ("server_tool_use", "mcp_tool_use") and b.id not in answered
]
```

Calls whose result block is present are complete and need nothing further. With programmatic tool calling, an unmatched `code_execution` block has already started and is paused waiting for `tool_result` blocks.